**`CLAUDE_CODE_MCP_SERVER_NAME` in the client secret helper**

`CLAUDE_CODE_MCP_SERVER_NAME` is normally set to the `name` of the `managedMcpServers` entry when Claude Desktop on 3P (third-party) runs an `oauth.clientSecretHelper` script. One script can therefore serve several servers. The script should put the variable in double quotes, compare it with the names it expects, and not pass it to another command.

```sh
#!/bin/sh
case "$CLAUDE_CODE_MCP_SERVER_NAME" in
  server-a) printf '{"clientSecret": "<secret-a>"}' ;;
  server-b) printf '{"clientSecret": "<secret-b>"}' ;;
  *) exit 1 ;;
esac
```